**Must my advisor's model support async tools?**

*My Claude Managed Agents agent has an advisor on a different model. I don't know whether that model supports async tools. Will it block me from creating an async session?*

It won't. When you create a session with `async_tools` set to `{"type": "enabled"}`, the API checks model support, but it skips the advisor's model. The check covers the agent's own model after any overrides and the model of each predefined agent that the agent lists, so those are the ones to verify.

The advisor is also outside the feature at run time. The session's `async_tools` setting covers the primary thread, subagents and the threads of workflow runs, and it doesn't cover the advisor's thread. Enabling async tools therefore neither depends on the advisor's model nor applies to the advisor's thread.